**Decision guide: does the iHatePosting plugin match the job?**

Three questions help determine whether iHatePosting, Parag Hasmukhbhai Gajera's plugin in the Claude marketplace, suits a piece of social media work. The answers rest on the plugin's own marketplace description.

**1. Is the task one of the four that the plugin names?**

The stated uses are tracking analytics, uploading media, managing integrations and scheduling posts. Someone who wants to queue a week of posts is asking for scheduling, and someone who wants to see how those posts performed is asking for analytics tracking. Both requests fall within the description.

**2. Are the accounts on a named platform?**

Coverage extends to 15 platforms, given here in alphabetical order: Bluesky, Discord, Facebook, Google Business, Instagram, LinkedIn, Mastodon, Pinterest, Slack, Telegram, Threads, TikTok, Tumblr, X and YouTube. For LinkedIn, the description specifies profiles as well as pages. A shop that posts to Instagram, Pinterest and Google Business would find all three on the list, and so would a community group that uses Discord, Telegram and Mastodon.

**3. Will the work go through the iHatePosting CLI?**

The plugin is a social media automation skill made for one particular tool, the iHatePosting CLI (command-line interface, a program driven by typed commands). Its four functions are carried out through that CLI, so the plugin is relevant when that tool is the one in use.

When all three answers are yes, the job matches what the iHatePosting listing says the plugin does.